# `seat_tiers_purchased` (Claude Compliance API activity type)

`seat_tiers_purchased` records that seat tiers were purchased or upgraded on a subscription. Anthropic's Compliance API returns it from `GET /v1/compliance/activities` as a `SeatTiersPurchased` object. Its `item_allocations` field is a map of numbers that gives the desired seat tier allocations, with the item type as the key and the quantity as the value. The map is optional and may also be `null`, so a reader should not count on it being present.